A product manager rewrote the instructions for his team's agent on Monday, and by Wednesday the results look worse. He needs to confirm the drop and get back to the earlier wording.

The Claude Managed Agents notebook `CMA_prompt_versioning_and_rollback.ipynb`, in the anthropics/claude-cookbooks repository, rehearses this sequence using server-side prompt versioning. The steps are to create v1, evaluate it against a labelled test set, ship v2, detect a regression, and roll back by pinning sessions to version 1.

Two parts of the API carry the workflow: `agents.update`, and version pinning on `sessions.create`, which is where a session is tied to version 1 for the rollback. The notebook also takes up a process question that matters to him as much as to his engineers, namely where the review gate moves when prompts are not code.